**Q: Where does `agentPushNotifEnabled` go, and what's the default? I found it in my `~/.claude.json` from an old install.**

`agentPushNotifEnabled`, the Claude Code setting that lets Claude send push notifications to your phone, is a Boolean that works in any settings file: user (`~/.claude/settings.json`), project (`.claude/settings.json`), local (`.claude/settings.local.json`), or the managed settings your organization deploys.

```json
{
  "agentPushNotifEnabled": true
}
```

Your old entry still counts, because Claude Code also reads a value that older versions left in `~/.claude.json`. When the key is unset, Claude Code uses the value saved to your account, and it falls back to `false` if your account has no saved value. Remember that the key alone doesn't deliver notifications until mobile push notification setup is complete.